Holding a valid Compliance API key does not settle access in two cases. In the first, a caller wants to read a flagged message, and the credential for that is an access token rather than a key. In the second, a caller wants to use a Console Admin API key from the Claude Console for Safety Cases, and the time of creation decides the outcome: the key has to have been made while the Safety Cases API was available.